**Benefits of the batch-processing loop pattern**

The batch-processing loop is a programmatic tool calling pattern on the Claude API in which Claude's code calls your tool for each item in a list, using the code execution tool at `code_execution_20260120` or later. It brings three gains. Model round trips fall from N, one per item, to 1. Large result sets are processed in code before anything returns to Claude. Tokens are saved because only aggregated conclusions come back instead of raw data.